Two things puzzle Oleg, a site reliability engineer at an insurance software firm. He corrected the settings of a Claude API trace export and switched it back on, yet the earlier delivery results are still showing. He also wrote a watcher that polls the last-modified timestamp to catch delivery trouble, and it never fires.

Both behaviors are expected for a telemetry destination, the Claude API's term for an OpenTelemetry destination registered for an organization. Its delivery health fields hold the most recent delivery results that the API records. Changes to the destination's configuration or state don't reset these fields, so Oleg's fix did not clear the old results. In the other direction, changes to the delivery health fields don't change `updated_at`. His watcher should read the delivery health fields themselves. The same rules apply to `TelemetryDestinationDeliveryHealth` and `TelemetryDestinationSignalDeliveryHealth`.